**Q: I've been browsing Anthropic's financial-services repository on GitHub and noticed LSEG has a plugin there. Is there something in it that gives me a quick overall picture of a single stock?**

Yes. The LSEG Financial Analytics Plugin, a partner-built plugin in the `anthropics/financial-services` repository, includes a command called `/research-equity`. It generates a comprehensive equity research snapshot that brings together four kinds of information: analyst consensus estimates, historical financials, price performance and macroeconomic context. The data comes from LSEG's quantitative analytics, historical pricing and macroeconomic data tools. Like the plugin's other commands, it chains several LSEG tool calls into one analysis, so the user does not have to call each tool separately. It is one of eight workflows in the plugin.